**Q: I don't need to draw every frame that Zoom's Linux Video SDK sends me. Is there a simple way to cap how often my renderer draws?**

Drop the frames that arrive too early. The Zoom plugin's Linux guide, in Anthropic's knowledge-work-plugins repository, gives an example class named `ThrottledRenderer`. It uses `std::chrono::steady_clock` to measure the time since the last rendered frame. When `onRawDataFrameReceived` fires sooner than `1000 / target_fps_` milliseconds after that frame, it returns without rendering. Otherwise it updates the timestamp and draws. The example's target is 30 fps.

```cpp
class ThrottledRenderer : public IZoomVideoSDKRawDataPipeDelegate {
    auto last_frame_ = std::chrono::steady_clock::now();
    const int target_fps_ = 30;

    void onRawDataFrameReceived(YUVRawDataI420* data) override {
        auto now = std::chrono::steady_clock::now();
        auto elapsed = std::chrono::duration_cast<std::chrono::milliseconds>(now - last_frame_);

        // Throttle to target FPS
        if (elapsed.count() < (1000 / target_fps_)) {
            return;  // Skip frame
        }

        last_frame_ = now;
        RenderFrame(data);
    }
};
```